"One review proves nothing," says Dmitri, a QA lead at a logistics company. He has been rerunning automated review on an old buggy change and tallying on paper whether the flaw gets mentioned.

An eval from Claude Code's `/eval-builder` replaces the tally. It runs `/code-review` on each pull request in a test set, the saved list of past pull requests, and checks whether the review reports the bugs already known. By default, `/code-review` reviews each pull request three times at `high` effort.

The run starts when Dmitri approves it after Claude offers it. Before that, Claude shows the number of reviews and the run's cost limit, and the total can be higher than that limit.

`/eval-builder` is in public beta on Claude Code v2.1.346 or later with a Claude subscription. Code review evals need a session model other than Claude Opus 5.